**Path validation and permissions checks in the text editor tool**

Path validation and permissions checks are two security measures that belong in any implementation of the Claude API text editor tool (`str_replace_based_edit_tool`). Validating file paths prevents directory traversal, meaning a path that reaches outside the directories the application intends to expose. Permissions checks govern whether a requested read or write may go ahead. Both are needed because this is a client-side tool: it runs in your environment and has access to your local filesystem, so proper security is the implementer's job.